**I've got a compliance key and just want a quick terminal command to see our organizations. What do I run, and where does the key go?**

Put the key in an environment variable named `ANTHROPIC_COMPLIANCE_API_KEY`, then call the List organizations endpoint of Anthropic's Compliance API with curl:

```bash
curl https://api.anthropic.com/v1/compliance/organizations \
    -H 'anthropic-version: 2026-10-21' \
    -H "Authorization: Bearer $ANTHROPIC_COMPLIANCE_API_KEY"
```

The compliance API key travels as a bearer token in the `Authorization` header, and the other header sets `anthropic-version` to `2026-10-21`. This `GET /v1/compliance/organizations` request has no query parameters, so it uses the default `limit` of 1000 and returns organizations under the parent, oldest first.